**Filter the outgoing copy, not the stored conversation**

After Claude Sonnet 5.6 declines a request, a developer who writes the retry for Claude Sonnet 5 may need two versions of the conversation. The stored history retains everything. The copy sent to Claude Sonnet 5 lacks the messages that this model doesn't support, and it goes out with no fallback credit token, even though `claude-sonnet-5` is a permitted fallback model. The content that triggers this handling is any `system` message placed in `messages`.